**Q: To see a tunnel's token in Anthropic's TypeScript SDK, I figured there'd be a GET on some token endpoint. And how do I rotate it?**

Revealing the token is a POST, not a GET. The beta Tunnels resource has two token methods, each taking the tunnel's ID first:

```ts
const token = await client.beta.tunnels.revealToken(tunnelID, { ...params });
const rotated = await client.beta.tunnels.rotateToken(tunnelID, { ...params });
```

`revealToken` sends POST /v1/tunnels/{tunnel_id}/reveal_token, and `rotateToken` sends POST /v1/tunnels/{tunnel_id}/rotate_token. Either call returns a `BetaTunnelToken`, a separate type from the `BetaTunnel` that `client.beta.tunnels.retrieve` returns. The SDK method names are camelCase, while the endpoint names use underscores.